**Peak tokens per minute** is the numeric core of the **Request higher limits** form in the Claude Console for Claude Platform on AWS. Enter peak **Input** and **Output** tokens, not daily totals; the numbers apply to each model chosen in **Which models?**. Exclude cache-read tokens from **Input**, since for most models they don't count toward input-token limits. The form also takes your use case and reason (the place for per-model numbers or a higher tier or spend cap), **Expected monthly spend** in whole US dollars, and one **Contact email**. Every field must be filled, and rough estimates are fine.